`/v1/agents` objects in Claude Managed Agents (beta) are the persisted agent configs that sessions depend on. No session starts without one, because each session references an agent object that was created beforehand. The required order therefore has two steps with different frequencies: create the agent a single time and store its ID, then start a new session on every run, reusing that stored ID.